Seven days after the last turn is how long files survive for two kinds of session when self-hosted Claude Managed Agents runs on Docker Compose: one that is idle with no tool call waiting, and one that ended by a failure. Archiving the failed session doesn't change its 7 days. Otherwise, archiving leads to removal within about 1 hour, and deleting within about 2 hours. What the stack removes in each case is the session's `/workspace` volume and all its files.